Noah has finished a feature in a hurry and suspects it contains duplicated helpers and a wasteful loop or two. Before opening a pull request, he usually writes Claude Code a long prompt asking it to tidy up whatever he touched.

The `/simplify` command covers that request. It is a bundled skill, one that ships with every Claude Code install, so Noah has nothing to write or set up. A skill is a packaged set of instructions that teaches Claude a specific workflow.

When run, `/simplify` reviews the recently changed files for reuse, quality and efficiency issues. It does more than report: it goes on to apply fixes. Noah can look over the result with `/diff`, the interactive viewer of uncommitted changes.